Every recipe in a meal-kit app has two parts that Claude produces: a structured ingredient file and a friendly cooking narrative. Both are written in one pass, and an editor catches the mistakes afterwards by hand.

A feedback loop inside an Agent Skill moves that checking into the workflow. A Skill is a set of instructions, in `SKILL.md`, that Claude reads when the task is relevant. The common loop is "run validator → fix errors → repeat", and it greatly improves output quality.

The validator can take two forms. In a Skill with code it is a script: Claude runs it after an edit, fixes what the error message reports and runs it again. In a Skill without code it is a reference document such as `STYLE_GUIDE.md`, which Claude applies by reading and comparing. A script suits the ingredient file, and a style guide suits the narrative. Either way, work proceeds only once the check passes.